Adding a code execution version such as `code_execution_20260120` to a custom tool's `allowed_callers` makes that tool callable from Claude's code, the Claude API feature named programmatic tool calling. The change breaks the request if the tool's `input_schema` loops back on itself through a `$ref`. A reference cycle of that kind rules a tool out for programmatic calling, and the whole request fails. You can recognize the cause from the response: a `400 invalid_request_error` with `Circular $ref detected` in its message.